"Which of these two IDs goes in the ticket?" asks a junior engineer at a company that makes invoice-matching software. The product reaches Claude through Claude Platform on AWS, and the responses there carry two identifiers.

They serve different systems. The AWS request ID arrives in the `x-amzn-requestid` header. It is the primary ID and is indexed in CloudTrail, so it is the one to search for when tracing the call in CloudTrail. The Anthropic request ID arrives in the `request-id` header. It is the secondary ID, and it belongs in Anthropic support tickets.

To log both, the engineer reads `x-amzn-requestid` through the SDK's raw-response accessor, the method that exposes response headers. In the Python SDK that is `with_raw_response`. The Anthropic ID on a successful Python response is also available as `message._request_id`.